An application that already has a client from the `httpx` package cannot reuse it with the Anthropic Python SDK: passing it in raises a `TypeError`. The reason is that the SDK sends its requests with a different package, `httpx2`, which is a fork of `httpx` with a compatible API. Any proxy or transport customization therefore belongs on an `httpx2` client, and the argument that receives that client is `http_client`.

```python
from anthropic import Anthropic, DefaultHttpxClient

custom_http = DefaultHttpxClient(proxy="http://my.test.proxy.example.com")
client = Anthropic(http_client=custom_http)
```

`DefaultHttpxClient` keeps the SDK's default configuration, such as its timeouts.